**Using the S3, Redis and Postgres reference adapters**

The S3, Redis and Postgres reference adapters for the Claude Agent SDK's `SessionStore` interface are example code in the TypeScript and Python SDK repositories and are not published as packages. Using one takes three steps. Copy the adapter for the storage type closest to your backend into your project, install your backend's client, and adapt the code. A copied adapter is imported from a local path, while the client comes from its own package:

```typescript
import { S3Client } from "@aws-sdk/client-s3";
import { S3SessionStore } from "./S3SessionStore"; // copied from examples/session-stores/s3
```